Each time an event-planning agency signs a client, its coordinator opens a new Zoom channel by hand, posts a welcome note, answers beneath it, and later corrects details that changed. She asks the agency's developer whether a script acting under her name could handle these chores.

The Team Chat skill in the partner-built Zoom plugin, from Anthropic's knowledge-work-plugins repository, lists five key features of the Zoom Team Chat API: sending messages to channels or as direct messages, listing a user's channels with metadata, creating public or private channels programmatically, threaded replies to specific messages, and editing or deleting messages.

Her tasks map onto that list: create the channel, post the welcome, reply in a thread, and edit or remove a message. The API works at user level, so messages appear as sent by the authenticated user. It requires User OAuth (`authorization_code`), and its endpoints fall under `/v2/chat/users/...`.